Each quarter, finance analyst Keiko walks Claude through the same variance analysis: compare actuals to budget, flag the big gaps, then write explanations in a set order. When she forgets to mention a step, the report comes out differently.

A custom Skill in the Claude apps fixes this. Skills are folders of instructions, scripts and resources, and they are best for repeatable workflows, multi-step tasks and consistent methodology. Keiko starts a new chat, says she wants a skill for quarterly variance analysis, answers Claude's questions, uploads a past report she likes, and clicks Save skill. Claude then invokes it automatically on relevant tasks. Skills are on all plans but need Code execution and file creation. On Enterprise plans, an organization Owner must enable both Code execution and Skills in Organization settings before members can use them; Team plans have the feature on by default.